**Running Claude Opus 5 without thinking**

To get a response from Claude Opus 5 with no thinking, the effort level has to be `low`, `medium` or `high`. The two top levels, `xhigh` and `max`, cannot be paired with switched-off thinking, and the Claude API answers that combination with a 400. The off setting is `thinking: { type: "disabled" }`, so this TypeScript pairing fails:

```typescript
thinking: { type: "disabled" },
output_config: { effort: "max" }, // 400 on Claude Opus 5
```